Changing only the model ID in the Messages API request below would produce a 400 error on Claude Haiku 5.5, because that model rejects an enabled thinking budget:

```json
{
  "model": "claude-haiku-4-5",
  "max_tokens": 16000,
  "thinking": { "type": "enabled", "budget_tokens": 8000 },
  "messages": [{ "role": "user", "content": "..." }]
}
```

To make it work, set `"model": "claude-haiku-5-5"`, control the amount of thinking with something like `"output_config": {"effort": "medium"}`, and swap the budget for adaptive thinking, written `"thinking": {"type": "adaptive"}`.